Seat changes, lost codes and refund requests at a concert-ticket marketplace go to Claude Opus 5, under instructions that piled up while the service ran on Claude Opus 4.8. The developer assumes that cutting any of them saves money only by giving up correct answers.

Anthropic's measurement points the other way. A prompt audit, which removes patterns written for an older model, improved both numbers in an August 2026 evaluation of 44 deterministically graded support tickets. On Claude Opus 5, audited prompts cost 14% less per ticket than the unaudited Claude Opus 4.8 prompts, and correctly resolved tickets went from 92% to 97%. The accuracy gain has a 95% confidence interval of 3 to 8 points.

The marketplace can repeat the comparison: run a fixed ticket set on Claude Opus 5 with the old prompt and the audited prompt, and record cost and correct resolutions for each.